Gabriel's company, a stationery supplier, runs its back-office assistant on an older model, and he has noticed that the saved conversation sometimes no longer matches the list in memory after a long session.

In Anthropic's `commerce-agents` repository, `merchant_agent_runtime` gives a model before 5.5 a different loop. The context goes in as a second system block, the loop adds forced grounding reads and the staging reminder, and a turn ends on its chips (see `round_closes_turn` in `commerce_common/turn.py`). That loop also compacts a long `messages` list, which explains Gabriel's mismatch. The signal is in `turn_complete`: when it has a nonzero `results_cleared`, the host stores the whole list again rather than keeping its earlier copy. The "Earlier models" part of `docs/deployment.md` compares the two loops.